**Watching a team of agents work**

Which teammate just started, which one reported back, and when is it time to stop listening? A multiagent session in Claude Managed Agents (beta) answers each question with an event. A new thread appears as `session.thread_created`, named in `ev.agent_name`. A returning report shows up as `agent.thread_message_received`, with the sender in `ev.from_agent_name`. The loop can end at `session.status_idle`. All three are read in Python by iterating over `client.beta.sessions.events.stream`.

```python
spawned, reported = [], []
with client.beta.sessions.events.stream(
    session.id, betas=["managed-agents-2026-04-01"]
) as stream:
    for ev in stream:
        if ev.type == "session.status_idle":
            break
        if ev.type == "session.thread_created":
            spawned.append(ev.agent_name)
        elif ev.type == "agent.thread_message_received":
            reported.append(ev.from_agent_name)
```